Ahead of a launch review, the tech lead of a moving-company quote tool must mark which parts of the Claude integration depend on features still in a preview stage. The tool chats with customers, reprocesses old quotes in bulk, and may soon run an agent.

The Claude API draws the line clearly. Three APIs are in beta: the Agents API (`/v1/agents`), the Sessions API (`/v1/sessions`) and the Environments API (`/v1/environments`). Beta features are accessed with beta headers.

Six others are not listed among the beta APIs: Messages, Message Batches, Token Counting, Models, Files and Skills. Customer chat on `POST /v1/messages` and bulk reprocessing on `POST /v1/messages/batches` therefore stay off the lead's beta list. The planned agent goes on it, because agent configurations, sessions and sandbox templates all come from the three beta APIs.